# Troubleshooting: sessions skip the self-hosted Agent Proxy

**Symptom:** Claude Code sessions on a self-hosted runner connect directly to hosts instead of going through the Agent Proxy (public beta), and no error appears.

**Check the startup log.** A runner that has the proxy's address logs this text at startup, followed by the address:

```text
Every session on this runner goes through the agent proxy at
```

If the line is missing, set `https://<proxy-host>:8443` with the `--agent-proxy-url` flag or the `SELF_HOSTED_RUNNER_AGENT_PROXY_URL` environment variable. Every runner and every orchestrator needs it. Where an orchestrator starts runners on demand, its `spawn-runner` hook receives the address in that variable and has to set it on each new runner. Allow the hosts that sessions need before handing out the address.

**Check each copy of `claude`.** The minimum is Claude Code v2.1.352, and it applies to the `claude` that wrapper scripts and lifecycle hooks start too. A build without Agent Proxy support silently ignores the address in its environment variables, which leaves its sessions able to connect directly. Confirm that git is 2.31 or later while you are there.

**Check wrappers and hooks.** A script that starts `claude` must hand on the environment variables that the runner gave it. One that drops them causes the same silent bypass.

**Check the route to the proxy.** Runners need a direct path to the Agent Proxy, so a corporate egress proxy doesn't belong between them. Under the runner egress rule, the network rule that limits what runners can reach, `HTTPS_PROXY` stays unset on runners.